Before wiring Claude events into a city library's log search, a developer must decide which fields to index and which may be empty. Entries from the Compliance API Activity Feed share one top-level shape, the Activity object:

- `id`: a unique string.
- `created_at`: when it happened, in RFC 3339 format.
- `type`: a string such as `claude_chat_created`.
- `actor`: a discriminated union, meaning `actor.type` decides which other actor fields exist.
- `organization_id` and `organization_uuid`: the same scope, the second as a UUID. Either is a string or `null`.

`null` appears for events not tied to an organization, such as activities belonging to a member's account. On a copy of an activity, the value is the organization that received the copy. Extra fields depend on `type`, for example `claude_chat_id` on chat events or `claude_file_id` on file events, so index those as optional.